The user profile ID goes on a non-EFS request by itself. When a platform on Amazon Bedrock calls Claude for an end customer who doesn't use Enterprise Frontier Safeguards (EFS), it names no project. With the Anthropic Python SDK, that means passing `user_profile_id` and omitting the `X-Amzn-Bedrock-ProjectIdentifier` header:

```python
from anthropic import AnthropicBedrock

client = AnthropicBedrock(aws_region="us-east-1")

message = client.messages.create(
    model="us.anthropic.claude-fable-5-2",
    max_tokens=128,
    messages=[{"role": "user", "content": "Hello"}],
    user_profile_id="uprof_011CZkZCu8hGbp5mYRQgUmz9",
)
```

Serving a Claude Fable model this way requires the account's `aws_review` retention mode in that Region. If the request is retained, Amazon stores and reviews it.